The SHA-256 fingerprint of a CA certificate registered for an MCP tunnel is reported in lowercase hexadecimal, for example `9f86d081884c7d659a2feaa0c55ad015a3bf4f1b2b0b822cd15d6c15b0f00a08`. In the Claude Admin API, the deprecated beta endpoint `POST /v1/organizations/tunnels/{tunnel_id}/certificates` includes that string in its response. The place to read it is the `fingerprint` field of the returned `BetaOrganizationTunnelCertificate` object.